A personal Developer API key on Claude Platform acts as its owner and has that owner's roles. Its life is tied to the owner's place in the organization: once the person leaves or is removed, the key stops working. That makes it unsuitable for shared or unattended workloads. Give those a service account key, which acts as a service account, keeps working when one person leaves, and stops working when the service account is archived.